**How do I remove a domain entry from one of my Claude Tag Bundles through the API?**

Call the Delete Bundle Domain method, which is part of the beta Claude API. Send an HTTP `DELETE` request to this path:

```
DELETE /v1/organizations/claude_tag/bundles/{bundle_id}/domains/{domain_id}
```

The entry that you want to remove is called a Bundle Domain, and it is addressed through the Claude Tag Bundle that it belongs to. Replace `{bundle_id}` with the Bundle's identifier and `{domain_id}` with the Bundle Domain's identifier. Both go in the URL path, so you need to know both values before you make the call. The full URL starts with `https://api.anthropic.com`.